The process-letter skill in Anthropic's Investment Banking plugin (GitHub repository anthropics/financial-services) ends its workflow with an output step. It produces a Word document (.docx) with professional letter formatting and a placeholder for the firm's letterhead. A track changes version for client review is part of the output as well. The letters concerned are process letters and bid instructions for sell-side M&A processes.